**How to build personas with the synthesize-research skill**

A persona is a profile that represents one cluster of similar users. The synthesize-research skill, part of Anthropic's product-management plugin, says personas should emerge from research data, not imagination, and it builds them in four steps.

1. **Identify behavioral patterns.** Look across participants for clusters of similar behaviors, goals and contexts.
2. **Define distinguishing variables.** Find the dimensions that separate one cluster from another, such as company size, technical skill, usage frequency or primary use case.
3. **Create a persona profile for each behavioral cluster.**
4. **Validate with data.** Ask whether each persona segment can be sized using quantitative data.

The skill supplies a template for the profile. It begins with the line `[Persona Name] — [One-line description]` and continues through six sections:

- "Who they are" records role, company and experience level.
- "What they are trying to accomplish" covers goals, jobs to be done and how they measure success.
- "How they use the product" describes usage, workflows and companion tools.
- "Key pain points" lists the top 3 frustrations or unmet needs, plus workarounds.
- "What they value" includes what would make them switch or churn.
- "Representative quotes" holds 2-3 verbatim quotes.

Before finishing, compare the set with the mistakes that the skill lists. Demographic personas define people by age, gender or location, although behavior predicts product needs better than demographics. Too many personas is a second error: 3-5 is the sweet spot, and more than that are not actionable. Fictional personas rest on assumptions rather than research data, and static personas are never updated as the product and market evolve. The last mistake is a persona without implications, since one that changes no product decisions is not useful.